The `/review-contract` command in the LegalZoom plugin, listed in the Claude plugin marketplace, works through a contract in several ways. It classifies what type of agreement the document is and extracts the governing jurisdiction. It also evaluates key provisions, among them liability, IP, confidentiality and payment terms. Clauses that need negotiation are flagged, and the command recommends attorney review when that is warranted.